A support engineer keeps getting reports that "the call didn't start," and the app's logs cannot tell her whether the host was late or the connection broke. She wants a log line for each stage. The Zoom plugin for Claude (anthropics/knowledge-work-plugins) includes a Windows Meeting SDK authentication guide whose `onMeetingStatusChanged(MeetingStatus status, int iResult)` listener switches on seven statuses: `MEETING_STATUS_IDLE`, `MEETING_STATUS_CONNECTING`, `MEETING_STATUS_WAITINGFORHOST`, `MEETING_STATUS_INMEETING`, `MEETING_STATUS_DISCONNECTING`, `MEETING_STATUS_ENDED` and `MEETING_STATUS_FAILED`. Each case prints its own message. The example sets `g_inMeeting` to true on entering the meeting and back to false when it ends.

```cpp
case MEETING_STATUS_WAITINGFORHOST:
    std::cout << "[MEETING] Waiting for host..." << std::endl;
    break;
case MEETING_STATUS_FAILED:
    std::cerr << "[MEETING] FAILED - Error: " << iResult << std::endl;
    break;
```

On failure, `iResult` is printed as the error code, which gives her a number to include in the ticket.